The capabilities of Claude Opus 4.5 can be summed up by what goes in and what comes out. Input may be text, images or both, while output is text alone. The context window is 200K tokens, or about 150k words. Max output, which is the limit on the synchronous Messages API, is 64K tokens. The model is deprecated, with retirement set for January 22, 2027.